**The run1-toml difference report**

The file `examples/run1-toml/diff-report.md` in Anthropic's code-migration-kit-with-claude-code repository is a difference report preserved from the kit's first dogfood run. It compared two TypeScript translations of `encoder.py` from the Python library toml 0.10.2. Translation A followed the migration rulebook, and Translation B was a scratch baseline written independently. The report found 14 material differences and gave each a verdict. Its tally was rulebook right 9, native right 2, both defensible 2 and both wrong 1, where "native right" means that B's independent answer won.